JSON Schema is the standard that structured outputs on the Claude API support for describing the shape of Claude's response. That support has two boundaries: a set of JSON Schema limitations, and complexity limits. A schema sent in `output_config.format` is therefore written in standard JSON Schema, and it also has to stay within both of those boundaries.